**Code review: a Python script that estimates Claude API savings**

A teammate submitted this plain Python estimator. It makes no API calls, and its variable names are the team's own. It sizes each cost lever's *ceiling*, the most that lever could save.

```python
caching = uncached_input_spend * (1 - SHARED_CACHE_READ_FRACTION)
batch = total_spend * 0.5
total_savings = caching + batch + input_hygiene
```

**Line 1, the base.** The script treats all spend behind `uncached_input_tokens` as cacheable. Only input that is shared and byte-stable across requests can form a cached prefix. Payload unique to each request never caches, so the measured tokens have to be blended with a reading of how the code builds requests. If most of the input is payload, or caching already works well, this figure should come out small.

**Line 1, the rate.** One constant cannot cover every model. The cache-read rate is a fraction of the base input price that differs by model, so take the rate for the model in use from the Pricing page.

**Line 2.** The batch ceiling is 50% of spend on standard-tier traffic that no one is waiting on. Applying it to the whole bill counts interactive requests and traffic that already batches. Confirm the discount on the Pricing page as well.

**Line 3.** Adding raw ceilings counts the same tokens twice. A document inlined in the prompt can be cached or deleted, and those two savings are mutually exclusive. Compute each ceiling unconditionally, rank them, then reduce each for its overlap with the levers above it, so the total cannot exceed the bill.

The first two lines, revised:

```python
caching = stable_prefix_spend * (1 - cache_read_fraction[model])
batch = standard_tier_can_wait_spend * 0.5
```